# Scenario: setting up two seat tiers in Claude for Government

An organization owner creates two self-managed seat tiers, Standard and Research. A seat tier sets which models its members may use and their spend limit. The owner has four questions to resolve.

*Where do newcomers begin?* The owner turns on **New members start here** for Standard. Release 2026.10.01.1 added this option to self-managed seat tiers so that an admin could select the starting tier.

*What happens to someone in both mapped groups?* An analyst belongs to the directory group mapped to Standard and to the one mapped to Research. Since release 2026.10.23.2, directory sync (SCIM) has resolved this by the directory group order: the highest group supplies the tier. With the Research group ranked higher, the analyst gets Research. That release warned that some members might change tier.

*Which model comes up first?* Each tier has a **Default model** setting, added in release 2026.10.14.1. The owner also selects **Always start with the default model** for Standard after confirming that devices run Claude Desktop 2.110.0 or later, which the option needs. Both settings appear in the seat tier create and update activities of the Compliance API.

*How do long prompts count?* Research members send large inputs. Release 2026.10.07.1 changed usage limits, spend caps and usage pages to count long-prompt requests at the model's higher price for them. This applies only where a model has such a price, so the owner checks that when sizing limits.